A principal investigator wants a chance to check the main numbers of his trial before anything gets assembled into a final document. He asks whether the drafting tool will run straight to the end without him.

The clinical-trial-protocol-skill, in the anthropics/life-sciences repository, is written to stop. After Step 4 completes, it pauses, tells Claude to display an exact Protocol Completion Menu without improvising or creating alternative options, and waits for his selection. The top of the menu reads:

```
✅ PROTOCOL COMPLETE: Protocol Draft Generated

Protocol Details:
  • Study Design: [Design from metadata]
  • Sample Size: [N subjects from metadata]
  • Primary Endpoint: [Endpoint from metadata]
  • Study Duration: [Duration from metadata]

Protocol file: waypoints/02_protocol_draft.md
File size: [Size in KB]
```

Step 5, the final concatenation, does not proceed until he chooses.